A helpdesk lead finds a spreadsheet export whose header row was lost. The columns hold long strings from a Claude session report, and she has to work out which identifies a person, a workspace, a session or an organization.

The values came from the Claude Compliance API's List local sessions endpoint, `GET /v1/compliance/apps/sessions/local`, where prefixes distinguish most identifiers. A session's `id` begins with `clls_`. A `workspace_id` begins with `wrkspc_`, as in `wrkspc_01SvYKoWVRVHoEbwESNvzYdR`, and is null for sessions not attributed to a workspace. A `user.id` begins with `user_`, as in `user_01GpKpLmNoPqRsTuVwXyZaBc`. The `organization_uuid` has no prefix: it is a plain UUID such as `9a1e0000-0000-0000-0000-000000000000`, naming the child organization the session belongs to.

The prefixes let her relabel the columns by eye. Code should treat the session `id` as an opaque string, because its format may change without notice.